Six sections carry a discounted cash flow (DCF) sheet from company identification to an implied share price. It opens with a Header and Market Data, moves to DCF Scenario Assumptions and then Historical & Projected Financials, continues with the Free Cash Flow Build, and reaches Discounting & Valuation as the sixth section. That sequence is the detailed DCF sheet structure that Anthropic's dcf-model skill, in the financial-services repository, gives Claude for Excel valuation models.